**Small structured files from Steps 0 and 1**

Between 1 and 15KB is the stated size of the files holding intervention information and research findings in Anthropic's protocol-generation workflow. They are kept as structured data so that they can be accessed programmatically, parsed easily and referenced easily. Step 0 (initializing the intervention) and Step 1 (researching similar protocols) produce them. The clinical-trial-protocol skill in the anthropics/healthcare GitHub repository calls these files JSON waypoints.